**Q: I'm estimating long-term S3 growth for our EFS bucket. What's the longest-lived data in there, and how are overwritten copies counted?**

Safety Case files other than summaries last longest, and that group includes your team's responses. In customer-owned storage for Enterprise Frontier Safeguards (EFS, beta), the setup file's lifecycle rules expire them after 2,555 days, or about 7 years.

Earlier versions run on their own clock. Each one is kept for 2,555 days, measured from the moment it stops being the current version. A response that gets replaced after a year therefore stays in the bucket for 2,555 more days from that replacement. Transcripts and Safety Case summaries are different: they expire after 28 days.